**A rejected settings call in a Claude Code mod**

An error shaped like `<calling mod>: $.settings.read: <reason>` means a mod asked for settings and a `settings.read` hook, some mod's handler for that event, turned the request down by returning `{ deny: reason }`. The same return plays out differently if the reader was Claude Code, which runs the hook from v2.1.304 onward. In that case the session goes on with the merged settings from before any hook answered, and you find the reason recorded in the debug log.